**`limited` networking validates a web tool's allowlist**

`limited` networking on a Claude Managed Agents cloud environment (beta header `managed-agents-2026-04-01`) adds a check between two lists. Each entry in `allowed_domains`, the allowlist of an enabled `web_search` or `web_fetch` tool, has to be within `allowed_hosts`, the environment's host list. If one entry falls outside, creating the session fails with a 400 error. A session update that adds such an entry fails the same way. The fix is to extend `allowed_hosts` with the host or to drop the entry from `allowed_domains`.